Three categories of Claude API input can often be dropped from a request or held back until later: oversized media, the schemas that describe tools, and reference material placed in the prompt. If an application pays for a style guide and a full set of tool schemas on every call, the removable or deferrable part has a measurable share of input spend. A cost review records that share as the ceiling for input hygiene.